A developer streams answers into a live study-help sidebar for nursing students. On some requests one model starts writing, stops, and another takes over. In his logs, the second model's input count includes text he never sent, and he wonders where it came from.

This is how server-side fallback counts usage in a stream. The beta Claude API feature (header `server-side-fallback-2026-07-01`) retries a refused request on another model. When the response is streamed, text that the first model wrote is counted twice: once in the first model's output tokens and again in the fallback model's input tokens.

Both figures appear in `usage.iterations`, the record of each attempt. The text shows in `output_tokens` on the first model's entry and in `input_tokens` on the `fallback_message` entry. Each attempt is priced at its own model's rates, so his cost estimates should keep both counts.